Making `auto` the default permission policy for a Claude Managed Agent's toolset in PHP involves three nested objects. The toolset takes a `defaultConfig`, that default config takes a `permissionPolicy`, and the policy value is `BetaManagedAgentsAutoPolicy::with()`. All three classes come from `Anthropic\Beta\Agents`, shown here for PHP SDK 1.0.0+ with both web tools off.

```php
BetaManagedAgentsAgentToolset20260401Params::with(
    defaultConfig: BetaManagedAgentsAgentToolsetDefaultConfigParams::with(
        permissionPolicy: BetaManagedAgentsAutoPolicy::with(),
    ),
    configs: [
        BetaManagedAgentsWebFetchToolConfigParams::with(enabled: false),
        BetaManagedAgentsWebSearchToolConfigParams::with(enabled: false),
    ],
)
```

With this setting, some calls can pause until the application answers them.